**Q: Reviewing a pull request that targets Claude Sonnet 5.6. It sets `speed: "fast"` and its output schema uses `nullable`. Should I flag either?**

Flag both, since each can produce a 400 on Claude Sonnet 5.6 and on Claude Opus 5.6.

For `speed: "fast"`, the answer depends on where the code runs. The request fails unless Anthropic's Fast Mode page lists it for that platform, so ask the author to confirm the listing or remove the field.

The `nullable` keyword isn't part of JSON Schema. These two models return a 400 for any structured-output or strict-tool schema that contains a keyword outside JSON Schema, and `nullable` is just one example. Read through the rest of the schema for other nonstandard keywords as well.